**Comparison: Sourcegraph's Two Feedback Workflows Built on Claude**

Anthropic's Claude Enterprise case study names two key workflows into which the code intelligence company Sourcegraph incorporated Claude. Both belong to the company's use of Claude for Work to convert community feedback into actionable insights for its product team.

| | Weekly community feedback reports | Competitor sentiment dashboard |
|---|---|---|
| Form | Comprehensive reports | A dashboard |
| Claude's part | Processed data from various sources to generate the reports | Was used by Sourcegraph to create the dashboard |
| Purpose | To inform the product team | To track and compare user sentiment across competitors |
| Related benefit in the case study | Faster community feedback analysis | Simpler competitor sentiment analysis |

The two differ in direction. The weekly reports gathered what Sourcegraph's own community was saying and delivered it to the people who build the product. The dashboard set competitors side by side according to user sentiment, meaning how users feel about them. A third benefit listed in the case study concerns the product team itself, which became more responsive to user needs.

The case study also reports effects of the feedback work as a whole. Automating much of the process with Claude freed employees to concentrate on high-value tasks and to act quickly on insights, which raised overall productivity. It also says Claude created a feedback loop between community input and product development, a cycle that keeps Sourcegraph's products evolving in line with user needs and expectations.